**Q: Tool Calls field in the Claude Cookbook "Tool evaluation" report: just a total number?**

No, it holds more than a total. In the report produced by that Python recipe (September 2025), the Tool Calls field of each task entry is JSON keyed by tool name. Under each name are `count`, the number of times the agent called that tool, and `durations`, a list with one duration per call. The photon energy task in the sample report used the calculator tool once, so its field reads:

```json
{"calculator": {"count": 1, "durations": [8.845329284667969e-05]}}
```

The mortgage payment task in the same report has `"count": 6` and six values in `durations`. The task's overall Duration is a separate field in the entry.